Ben cofounded a two-person recipe startup and watches every expense. His repository is small, so he assumes that a full security scan will be as quick and cheap as checking one pull request.

The Claude Security plugin's CI guide says otherwise. A whole-repository scheduled scan can take hours and cost much more than a pull request review, even on a small repository. It can also outrun the job's time limit, which is `timeout-minutes: 360` in the sample, and then it leaves no report.

Model choice matters too. According to the guide, Fable, the default model, costs several times as much as Opus for this scan, so the sample sets `model: opus`.

The guide tells Ben to check the first run's time and cost. To cut both, he can lower `scan_effort` (`low`, `medium` or `high`, with `medium` the default) or change `model`.